**Out-of-date Claude install on Enterprise Grid**

On Slack Enterprise Grid, Claude Tag words its out-of-date installation reply differently. Where a single workspace is told about "This workspace's Claude app installation", a Grid sees "this Slack organization's Claude app installation", and the request to reinstall goes to a Slack organization admin and covers the org-wide app. That admin opens one of the workspaces belonging to the Grid and, from there, chooses **Install to entire organization**.